Applications built on Claude Opus 4.1 have two extra tasks when they switch to Claude Opus 5.6 in the Messages API. First, any earlier version of the text editor tool should be brought up to date. Second, the code that inspects a response's stop reason needs a case for one more value, which is `model_context_window_exceeded`.